**Running code without loading it into context**

Code that can be executed without first entering the context window saves tokens and behaves deterministically. That saving has a limit, because patching the code or adjusting it for a specific environment may still require Claude to read it. The skill-creator guide, preserved in the plugin-dev plugin for Claude Code, makes both points about the scripts that a skill bundles in its `scripts/` directory, such as `scripts/rotate_pdf.py` for PDF rotation.